# Code review: a cleanup script for two cloud platforms

A teammate's shell script deletes telemetry destinations, the targets that receive spans from the Claude API, through the beta Delete a Telemetry Destination endpoint. It has one branch for Claude Platform on AWS and one for Google Cloud (Anthropic managed).

**AWS branch**

```bash
curl https://aws-external-anthropic.$AWS_REGION.api.aws/v1/organizations/telemetry_destinations/$DESTINATION_ID \
    -X DELETE \
    -H 'anthropic-version: 2026-10-21' \
    --aws-sigv4 "aws:amz:$AWS_REGION:aws-external-anthropic" \
    --user "$AWS_ACCESS_KEY_ID:$AWS_SECRET_ACCESS_KEY" \
    -H "x-amz-security-token: $AWS_SESSION_TOKEN" \
    -H "anthropic-workspace-id: $ANTHROPIC_AWS_WORKSPACE_ID"
```

*Reviewer:* Approved. Requests on Claude Platform on AWS use SigV4 signing, and this one sets it up correctly. `$AWS_REGION` appears in both the host and the `--aws-sigv4` string, the key pair goes in `--user`, and the `x-amz-security-token` and `anthropic-workspace-id` headers are present.

**Google Cloud branch**

```bash
curl https://claude.googleapis.com/v1/projects/$ANTHROPIC_GOOGLE_CLOUD_PROJECT/locations/global/claudeOrganization/invoke/v1/organizations/telemetry_destinations/$DESTINATION_ID \
    -X DELETE \
    -H 'anthropic-version: 2026-10-21' \
    -H "Authorization: Bearer $(gcloud auth application-default print-access-token)"
```

*Reviewer:* Also approved. The bearer token comes from `gcloud auth application-default print-access-token`. The URL runs through the project, `locations/global` and `claudeOrganization/invoke` before it reaches the endpoint's own path.

**Headers**

*Author:* Since this is a beta endpoint, do I have to add `anthropic-beta`?

*Reviewer:* No. The endpoint has two optional headers: `anthropic-beta`, an array of AnthropicBeta values, and `anthropic-version`, a string. Both branches send only the version header, and that is fine.

**Requested change**

*Reviewer:* Please print `$DESTINATION_ID` and ask for confirmation before either command runs. After deletion a destination can't be read, listed or restored, so a wrong ID can't be corrected afterward.